A DevOps engineer is reviewing a plan to move a Zoom event handler onto AWS Lambda, with separate staging and production environments. The plan also assumes that individual users will authorize the app. He asks what could go wrong.

The rivet-sdk skill in the partner-built Zoom plugin (anthropics/knowledge-work-plugins) names two risks for deploying Rivet with `AwsLambdaReceiver`, the receiver that is passed to a product-specific client as `receiver: new AwsLambdaReceiver(...)`.

The first is expecting User OAuth with an unsupported receiver flow. Since the plan relies on users authorizing the app, he should confirm that the receiver flow supports it before the team commits. The second is a secret token mismatch across Lambda environments. With staging and production running separately, he should verify that each environment holds the correct secret token.